**Q: Am I right that cutting a Claude bill in Microsoft Foundry involves more than switching models? I've heard prompts matter too.**

Yes. Anthropic's page for the November 12, 2026 webinar "Claude in Microsoft Foundry: control the cost, prove the value" names four ways to lower the cost of any Claude workload in Foundry. Choosing the right model is one. The other three are setting effort, caching prompts, and trimming instructions, so two of the four concern the prompt itself. The session was planned to begin with cost-lowering choices made on each Claude API call before turning to how Foundry and Claude keep spend visible.